A property-management dashboard stores only a single text value, `agent_abc123`, for the Claude agent that sorts repair tickets. Its developer is about to add database columns so that he can build a nested object for each run, and asks whether that is necessary.

It isn't. When `POST /v1/sessions` starts a session in Claude Managed Agents (beta header `anthropic-beta: managed-agents-2026-04-01`), the `agent` field accepts two ways of pointing at an existing agent. The short form is a string holding the ID:

```json
"agent": "agent_abc123"
```

The object form has `type`, `id` and `version`:

```json
"agent": {"type": "agent", "id": "agent_abc123", "version": 1}
```

The stored value fits the short form as it stands. If he later wants the request to state a version number, the object form has a field for it. With either form, the agent must have been created earlier through `POST /v1/agents`.